# Code review: a team's Claude Code onboarding snippet

A teammate submitted these setup notes for the Claude Code CLI:

```bash
# Homebrew: newest version, keeps itself updated
brew install --cask claude-code

# Linux and WSL: cancel if nothing prints
curl -fsSL https://claude.ai/install.sh | bash

# Windows, any shell
curl -fsSL https://claude.ai/install.cmd -o install.cmd && install.cmd && del install.cmd

# No login prompt once ANTHROPIC_API_KEY is set
cd your-project
claude
```

**Homebrew comment, first claim.** The `claude-code` cask does not deliver the newest version. It tracks the stable release channel, typically about a week behind, and it skips releases with major regressions. The cask that receives versions as soon as they ship is `claude-code@latest`.

**Homebrew comment, second claim.** Homebrew installations do not auto-update. Please tell readers to run `brew upgrade claude-code`, or `brew upgrade claude-code@latest` if they installed that cask, so that they get new features and security fixes.

**The `install.sh` comment.** The command is correct, and it covers macOS as well as Linux and WSL. The advice to cancel should go, since this installer shows no progress while it downloads Claude Code.

**The Windows comment.** That line is the CMD command. In PowerShell, the error to expect is `The token '&&' is not a valid statement separator`, and the remedy is the PowerShell command, `irm https://claude.ai/install.ps1 | iex`. The opposite mix-up gives `'irm' is not recognized as an internal or external command`, which means the reader is in CMD and needs the CMD command.

**The login comment.** Setting `ANTHROPIC_API_KEY` is only half of the condition. Claude Code asks whether to use the key, and it skips the login prompt when you approve. Otherwise, it prompts for login on first use.